Launching tests, analyzing the findings and confirming remediation, all without switching tools, is what one Claude marketplace listing means when it talks about making NodeZero a native part of AI workflows. By that listing's account, assessments are launched rapidly and their results are ingested to feed agentic verification workflows. The plugin it describes is Horizon3 NodeZero.